A document that exists only on disk has been neither seen nor checked, since the person reads the reply. For this reason each document must appear complete in the reply, with a Word or Excel copy allowed as an extra and `.txt` ruled out. Records bound for another skill are handled differently: they get saved and summarised, with no raw YAML pasted in. For approvals, Claude is to ask whose name goes on them instead of using the account's. These output rules belong to the breakdown-diagnosis skill in Anthropic's Claude for Manufacturing plugin.